**What can the Claude Files API do in Java besides upload?**

*We're building an admin screen for files our service has sent to the Claude API. Can we list them, look one up, or remove one?*

Yes. Alongside `upload`, `client.files()` in the Anthropic Java SDK has four more methods:

- `.list()` lists files.
- `.retrieveMetadata(String fileId)` fetches one file's metadata.
- `.download(String fileId)` downloads a file.
- `.delete(String fileId)` deletes a file.

The last three each take the file's ID as a `String`; an upload gives you that ID through `id()` on the returned `FileMetadata`. The Files API is out of beta, so send no beta header, and use Java SDK 2.56.0 or later.